**No spinner, because the text used to be the spinner**

The designer of a chess-coaching site deleted the loading animation long ago. While Claude analyzed a position, a running description of its reasoning scrolled under the board, and that was enough to show activity. In a staging test on a newer model, the area stays blank and then fills all at once.

This is expected. On Claude Opus 5.6 and Claude Sonnet 5.6, both launched on December 21, 2026, thinking summaries, the readable summaries of Claude's reasoning, arrive after the reasoning ends. They can still be shown to the player afterward, but they no longer signal progress during the wait.

Apps that displayed summaries live were told to add another progress indicator. The site should bring back an animation or status message before moving to `claude-opus-5-6` or `claude-sonnet-5-6`, and work through that model's migration checklist.